**Telling apart plugin errors that share a status**

A status such as `409` does not by itself say whether a name is taken or a scan is still processing. Where causes need different handling, the Plugins API for Claude Enterprise adds `details` inside the `error` object of the standard Claude API error shape:

```json
"details": {
  "error_code": "plugin_name_taken",
  "plugin_id": "plugin_01Hq3vX8kZcN2mB7pR4tY9wL"
}
```

A cause involving a plugin or version adds `plugin_id` or `plugin_version_id` there. Give support the body's `request_id`. In your own code, the field that identifies the cause is `error.details.error_code`.